**Q: If I give Opus Growth a short brief, can it build an actual campaign? And does it push changes without asking me first?**

It can build one, and it asks first. According to its Claude marketplace listing, the Opus Growth plugin turns a user's brief into a campaign on one of five platforms: Google Ads, Meta Ads, Microsoft Advertising, TikTok Ads or LinkedIn Ads. The listing also says that each change appears as a preview and is applied only once the user confirms it. The order is therefore brief, preview, confirmation, and nothing in the preview takes effect until the user has approved it.